A developer of a crossword-clue generator for puzzle publishers assumes that charging a publisher means collecting the publisher's own Claude credentials and calling the API as them. She has started sketching a table to hold those secrets.

Linked billing (in beta on the Claude API) doesn't work that way. After a publisher approves the developer's OAuth app, the developer's back end keeps sending the requests itself, authenticated as the developer's own operator service account. What changes is that a billed request names the publisher's user profile, the record in the developer's organization that stands for that customer. Anthropic reads the profile's ID on the request to decide whom to bill. So the sender is always the developer's service account, and the payer follows from the profile ID.